Two partners in a catering business need an events coordinator but haven't agreed on pay. One of them wants the job ad and a draft offer letter started today, with no salary to give yet.

The job-post-builder skill in Anthropic's small-business plugin has a rule for this, recorded in its reference file `gotchas.md`. If compensation isn't provided, Claude is to handle the two documents differently. In the job post, it omits the salary range entirely. In the offer letter, it uses this bracketed placeholder:

```
[ANNUAL SALARY — confirm with HR]
```

The file's bad example is Claude writing "USD 120,000–USD 150,000 DOE" when no range was supplied. The skill's instruction is explicit: "Don't invent a range." The reason given is that inventing compensation figures creates legal and HR liability. The plugin's README also states that it does not provide financial, tax, legal or HR advice.